The dcf-model skill, part of the model-builder plugin in Anthropic's financial-services GitHub repository, builds discounted cash flow (DCF) valuation models in Excel. Its first step tells Claude where to get data and in what order. MCP servers come first, if they are configured, because they supply structured financial data from providers like Daloopa. Historical financials that the user provides from their own research rank second. Web search or fetch ranks third and is used, when needed, for current prices, beta, debt and cash.